An online marketplace has two jobs that edit Claude's permitted addresses, one for office networks and one for servers. When they overlap, one receives a 409, and a blanket retry fixes it only some of the time.

Claude Platform's IP allowlist Admin API (beta header `admin-ip-allowlist-2026-10-22`) has two 409 codes in `error.details.error_code`, and they need different handling. `ip_allowlist_busy` means another change to the organization was underway, so the job waits a few seconds and resends. `ip_allowlist_version_mismatch` means the `ip_ranges_version` it sent doesn't match the stored list. The job must read again, reapply its change and send the result, as in this Python example:

```python
client = anthropic.Anthropic()

current = client.beta.organization.ip_allowlist.retrieve()
client.beta.organization.ip_allowlist.update(
    ip_ranges=[*current.ip_ranges, "2001:db8::/48"],
    ip_ranges_version=current.ip_ranges_version,
)
```